**Minimal question: what links an `mcp_toolset` entry to its server in a Claude Managed Agents agent?**

The name does. When you create the agent with `POST https://api.anthropic.com/v1/agents`, the string in the server's `name` appears again as the toolset's `mcp_server_name`. One entry goes in `mcp_servers`, and its partner goes in `tools`. Here both use `my-tools`:

```bash
curl -X POST https://api.anthropic.com/v1/agents \
  -H "Content-Type: application/json" \
  -H "x-api-key: $ANTHROPIC_API_KEY" \
  -H "anthropic-version: 2026-10-21" \
  -H "anthropic-beta: managed-agents-2026-04-01" \
  -d '{
    "name": "MCP Agent",
    "model": "claude-opus-5-6",
    "mcp_servers": [
      { "type": "url", "name": "my-tools", "url": "https://my-mcp-server.example.com/sse" }
    ],
    "tools": [
      { "type": "mcp_toolset", "mcp_server_name": "my-tools" }
    ]
  }'
```

Leave credentials out of both entries. Auth for the server's URL belongs in a vault, which a session attaches through `vault_ids`.